A developer listing the text documents (memories) in a Claude Managed Agents (beta) memory store can choose whether the `content` field is populated. The list endpoints offer that choice through the values `"basic"` and `"full"`. Fetching one memory with GetMemory, the SDK's `retrieve`, needs no such choice to get the full view, because `"full"` is its default. The parameter that holds these values is `view`.

```http
GET /v1/memory_stores/{memory_store_id}/memories
GET /v1/memory_stores/{memory_store_id}/memories/{memory_id}
```